`reference_id`, your own ID for an end customer, doesn't deduplicate calls to `POST /v1/user_profiles` on the Claude API. The endpoint isn't idempotent, so each call creates a new user profile even if `reference_id` matches an existing one. Create the user profile before the first request that carries its ID, commonly at onboarding, then store the returned ID and reuse it. In the Anthropic Python SDK:

```python
import anthropic

client = anthropic.Anthropic()

profile = client.user_profiles.create(
    external_user_details={"reference_id": "cust-8f2a1c"},
)

print(profile.id)  # store this ID and reuse it
```